An organization owner at a parks agency wants caseworkers to open the desktop app and see plain conversation only. She has been flipping several switches to get there.

Claude for Government has one control for this: **Claude Desktop home**, under **Product availability** on the **Config** page. It applies to Claude Desktop 1.52386.0 or later, and Anthropic sets its default. The choices are:

- **Standard**: Chat and Cowork (longer tasks that Claude works through on its own) combined
- **Simple**: Chat
- **Chat only**: Chat without Advanced file analysis
- **Off**: Code only
- **Separate settings**: the Chat, file analysis, and Cowork switches decide

She picks **Chat only**. Any choice the agency makes other than **Separate settings** overrides those switches, unless a level above has locked one. From November 10, 2026, members whose settings give them Cowork get **Standard** in Claude Desktop 4.29.0 or later.